**The bounds check `0 <= x < width and 0 <= y < height`**

`0 <= x < width and 0 <= y < height` is the test a Python driver for the beta computer toolset runs on Claude's point before scaling it, with `width` and `height` taken from the screenshot size. When the test fails, raise `ToolError` and name the point and the size. Don't nudge the point into range, because the click would then land somewhere Claude never selected.

```python
from anthropic.tools import ToolError

SCREENSHOT_SIZE = (1280, 720)
DISPLAY_SIZE = (2560, 1440)


def to_display(coordinate: list[int]) -> tuple[int, int]:
    x, y = coordinate
    width, height = SCREENSHOT_SIZE
    if not (0 <= x < width and 0 <= y < height):
        raise ToolError(f"[{x}, {y}] is outside the {width}x{height} screenshot")
    return x * DISPLAY_SIZE[0] // width, y * DISPLAY_SIZE[1] // height
```